**Q: Typing the Create Agent response by hand. Which simple fields are nullable, and what format are the dates?**

In the Managed Agents agent object that `POST /v1/agents` returns (a beta Claude API endpoint that needs `managed-agents-2026-04-01` in the `anthropic-beta` header), `created_at` is a string holding an RFC 3339 timestamp. `archived_at` is a date-time string recording when the agent was archived, and it is null for an agent that is not archived. Treat `description` and `system` as nullable too, since each is either a string or null. `metadata` is a map of strings.

A partial response with those nullable fields empty looks like this:

```json
{
  "type": "agent",
  "archived_at": null,
  "description": null,
  "system": null
}
```